`agent_identity.jwks_uri` (`CMA_AGENT_IDENTITY__JWKS_URI`) is the URL that the issuer's discovery document gives for the key set of agent tokens on a self-hosted Claude Managed Agents server. It defaults to `<issuer>/.well-known/jwks.json`, where `<issuer>` is the `agent_identity.issuer` URL. Leave it unset unless the key set is hosted outside the issuer URL. If you do set it, `export-issuer` needs the same value. Whenever a key changes, refresh the key set at each URL that serves your keys.